Kenji copied a success message from his screen into a test script. By hand, installing a Claude Code plugin showed a line beginning `Installed plugin:`. When the script captured the same command's output, an exact comparison against that text failed, although the install had worked.

The difference is expected. When `claude plugin` commands run in a terminal, success lines leave out the word `Successfully`. When stdout or stderr isn't a terminal, the word stays, so captured output reads like this:

```text
Successfully installed plugin: formatter@my-marketplace (scope: project)
```

Kenji can match the longer wording in his script, or stop comparing text. Every `claude plugin` subcommand exits `0` on success and `1` on failure, and `claude plugin install --json` prints a JSON object on the last line of stdout for scripts.